Diego's editor plugin keeps the list of templates from a Model Context Protocol (MCP) server for one hour, a number he picked by guessing. He would rather let the server say how long the list is worth keeping.

MCP specification 2026-07-28 provides exactly that signal. The `ListPromptsResult` that answers a `prompts/list` request has a required numeric field, `ttlMs`. It is a hint from the server stating how long, in milliseconds, the client MAY cache the response before re-fetching. Its semantics are analogous to HTTP Cache-Control max-age.

```json
"ttlMs": 600000
```

With this value, the server hints at 600,000 milliseconds, or ten minutes. Diego can drop his hard-coded hour and read `ttlMs` from each result instead. The unit is milliseconds, not seconds, and caching is permitted rather than demanded, since the field is a hint and the client MAY cache.